**Listing hosts or leaving them open**

Two keys go into a podcast-production agent's sandbox. The Notion key is only ever sent to `api.notion.com`. The other feeds a tool whose destinations can't be known beforehand.

Both are `environment_variable` vault credentials in Claude Managed Agents (beta, header `managed-agents-2026-04-01`): sandbox placeholders swapped for the real secret on outbound requests, not yet supported with self-hosted sandboxes. The `allowed_hosts` array in `networking` determines which hosts the swap may happen for. The Notion credential's Python `auth` dictionary includes:

```python
"networking": {
    "type": "limited",
    "allowed_hosts": ["api.notion.com"],
},
```

For the second key, `"type": "unrestricted"` exists for callers that reach domains you can't enumerate in advance. Limiting domains is strongly recommended, because it keeps the key from ever being shared with unauthorized hosts. Either way, the domain must also be allowed at the environment level for the agent to reach it.